**Q: We're on Claude Platform on AWS, and `external_storage_id` comes back from Terraform as an S3 ARN, not an `estrg_` ID. That's expected for AWS storage, isn't it?**

Yes. In the Anthropic Terraform provider's `anthropic_beta_workspaces` data source, the `external` block of both `safeguards_storage` and `transcripts_storage` (under `items.inference_data_privacy`) has a read-only string, `external_storage_id`. It holds the External Storage ID, which starts with `estrg_`. Through Claude Platform on AWS, storage whose `provider_config.type` is `aws` has its bucket ARN as its ID instead:

```
arn:<partition>:s3:::<bucket_name>
```

Here `<partition>` is the partition of the bucket's region. The ARN form depends on both conditions: going through Claude Platform on AWS and a `provider_config.type` of `aws`.